Claude Cowork, Anthropic's product for delegating tasks to Claude, continues working after the user closes their laptop. A task can be scheduled at any cadence and then runs unattended, so the user returns to a deck, spreadsheet or piece of research. Large projects are divided into chunks that run together, which lets Claude draft, research and organize at the same time.